**Credentials for setting `inference_data_privacy`**

`inference_data_privacy`, the Workspace field covering human review and storage destinations in the Claude API's beta Create Workspace endpoint, can be set with an OAuth token or with an API key that belongs to a user or a service account. An Admin API key is far more limited. It can only set `safeguards_storage` to `none`, and only when the organization is on zero data retention and the change doesn't detach storage. The field also requires `efs-2026-10-01` in the `anthropic-beta` header.